A product manager is trying to find feedback that a colleague left on a design draft, along with the conversation that produced the draft. Both were on claude.ai/design, the separate Claude Design site that Anthropic closed on December 14, 2026. They cannot be retrieved there or in Claude. Anthropic's changelog entry from that date states: "Chats and comments from claude.ai/design don't move over and can no longer be read." Projects are treated differently. For anyone who still has projects from the closed site, the Help Center covers how to move or download them before they are deleted. The manager can save the project that way, but the old comments and chat will not come with it.